**`toolPolicy` `allow` and the built-in GitHub connector**

`toolPolicy` set to `allow` for a named tool gained a stronger effect on the built-in GitHub connector in Claude Desktop v19.28495.1 (2026-12-15), for third-party (3P) deployments. Claude stopped asking before any of these tools if `toolPolicy` names it as `allow`:

- `merge_pull_request`
- `push_files`
- `create_or_update_file`
- `delete_file`
- `actions_run_trigger`
- `pull_request_review_write`
- `delete_repository`

To keep the question for one of them, set it to `ask` before updating.